An analyst at an investment firm spends her mornings switching between a portfolio monitoring system and a chat window, and she would like to ask questions about that data in one place. Her manager asks whether doing so would let the assistant see more than she can.

Lumonic, a plugin listed in the Claude marketplace, addresses both points. It connects Claude to permission-aware portfolio monitoring and reporting data, so she can analyze portfolio data and reporting in Claude. The listing answers the manager's question directly: "Claude can only access the Lumonic workspaces and data available to the authenticated user." If the analyst is the authenticated user, a Lumonic workspace that is unavailable to her is also unavailable to Claude. To set it up, she opens the Lumonic page in the marketplace and chooses "Add to Claude."